**Q: I assumed the Claude Academy Vertex AI course just has one test at the very end. Right?**

Not quite. "Claude with Google Cloud's Vertex AI" on Claude Academy has nine quizzes in total. Each of its eight topic modules closes with its own quiz, so you are tested on API access, prompt evaluation, prompt engineering techniques, tool use, Retrieval Augmented Generation, features of Claude, Model Context Protocol, and agents and workflows as you go. The ninth is the final assessment quiz, which comes after the last topic module. After the final assessment, the course lists a completion badge.